**Q: I'm new to the rotation. When something breaks, where do I ask claude-tag-oncall to dig in, and how much should I write?**

Ask anywhere in an incident channel, or reply in the alert's thread if you are in the team's monitoring channel, the standing channel where its alerts land. Either one invokes `incident-investigate`, the claude-tag-oncall skill that triages and investigates. One short sentence is the usual prompt, such as "@Claude investigate why the site is down" or "@Claude is this alert real?". The skill expands a prompt like that rather than expecting a detailed brief. Pasting an alert, monitor or dashboard link and asking what's going on works too.